**Q: Where do my Python files end up on the device when m5-onboard installs apps?**

The `install_apps.py` script in the m5-onboard skill (Anthropic's cwc-makers plugin) uploads every `.py` file from a source directory through the MicroPython REPL in paste mode. Root `*.py` files go to `/flash/`, and `apps/*.py` files go to `/flash/apps/`, the folder that UIFlow's stock launcher scans. The script then reboots the board via `repl_reset`.

```
python3 scripts/install_apps.py --port <PORT> --src buddy
```

One extra step applies when the bundle ships a root `main.py`. In that case the script also sets the stored NVS value `boot_option=2`, so UIFlow's own launcher doesn't run and that `main.py` takes over the boot flow.